The main `SKILL.md` file of a custom skill for Claude, which carries the skill's frontmatter and instructions, should be kept under 500 lines. Detailed reference material does not belong in it and should be moved to separate files in the skill's folder. A brand guidelines skill, for example, can keep its steps in `SKILL.md` and put its writing rules in `references/voice-and-tone.md`.